Priya runs a small catering business and keeps her menus in a Claude project. Tonight she wants to brainstorm a wild, one-off menu for a costume party, and she doesn't want those ideas remembered as her usual style or shaped by what the project has already stored.

Claude lets her turn memory off for just that chat. She starts a new chat, opens the "+" menu, and turns off "Memory." Timing matters: she has to do this before sending her first message. A project chat begun this way neither uses the project's memory nor adds to it. The same switch is available for a single chat outside a project, so she could also do this in a standalone conversation.